**Finishing an MCP consent after sign-in on Amazon Bedrock**

A person who has signed in at an MCP elicitation link in a beta Managed Agents session on Amazon Bedrock has not yet completed the consent. Once the browser is back at the application, the application must report the return on an AWS-defined route, with the credentials of the person signed in to it in that browser. Amazon Bedrock may then answer as the person, which need not stop the application from answering, since a second answer changes nothing. The reply at this point, and in the other cases listed for it, is a `user.mcp_elicitation_response` event whose `response` is `{"type": "accept"}`.